**Q: So my lead spends ages waiting on helpers, and one of my tools is slow. Will that dead time count in the clock Claude sees, and where exactly is the clock put? (Claude Cookbook latency recipe.)**

Yes, it counts. In the Python recipe "Multi-agent teams under latency pressure and budgets", the function `stamp_elapsed` runs right before every API call, so the number reflects the moment of sending, including time spent waiting on helpers or on a slow tool. On the first turn the line is appended to the task prompt, so the agent knows the elapsed time before acting:

```python
[{'role': 'user',
  'content': [{'type': 'text',
    'text': 'Find the best settings for our process.'},
   {'type': 'text', 'text': '[elapsed 192s]'}]}]
```

On later turns it goes at the end of the last tool result, next to any messages from other agents.